The marketing-claims-review skill, found in the product-legal plugin of Anthropic's claude-for-legal repository, states its purpose as finding the claims that will get a demand letter from a competitor or an inquiry from a regulator. It then suggests how to keep the energy of the copy while fixing the exposure. The skill describes the underlying tension this way: "Marketing wants to say the product is the best. Legal needs it to be true, or at least not provably false."